**Q: I work in finance and I'm not technical at all. If we add the Chargebee plugin to Claude, do I have to learn some query syntax, or can I just ask things in ordinary words?**

Ordinary words are enough, according to the Chargebee plugin's listing in the Claude marketplace. The listing says you can ask billing questions in natural language and get answers immediately, with Claude connected to your live Chargebee subscription, invoice, customer and payment data.

Five example topics appear in the listing:

- renewal risk
- payment failure patterns
- credit note gaps
- LTV (lifetime value) by billing cadence
- trial conversion

A question like "What patterns show up in our payment failures?" falls within the second of those topics.